A harvest-planning tool for orchard owners already calls a Claude model through a US Data Zone Standard deployment in Microsoft Foundry, the type that keeps inference within the United States. Its maintainer would like to swap in Claude Opus 5.6 and leave every other setting alone.

That swap isn't possible as a like-for-like change. In Microsoft Foundry, Claude Opus 5.6 (`claude-opus-5-6`) is hosted on Anthropic only, meaning inference runs on Anthropic infrastructure, and both Azure hosting and US Data Zone deployments need a model hosted on Azure.

The maintainer has two paths. Keeping the Data Zone setup means choosing among the models hosted on Azure. Adopting Claude Opus 5.6 means a Hosted on Anthropic deployment of the Global Standard type, and the model's data retention requirement should be checked before deploying it.